**Worked example: matching three requests to the Fastmail MCP server's tools**

Fastmail's MCP server, listed in the Claude marketplace, lets Claude work with a Fastmail account through named tools. MCP is an open standard for how AI clients talk to external data and tools. Fastmail gives three sample requests and says that, when Claude is pointed at the server, it will do them against the user's real Fastmail account. Each request concerns a different area of the account, and each area has its own group of tools.

*Request 1: "what's on my calendar tomorrow?"* This is a calendar question. The server's calendar tools are `list_calendars`, `search_events`, `compose_event`, `create_event`, `rsvp_event` and `delete_event`.

*Request 2: "draft a reply to Sarah's email about the Q3 budget."* Here the subject is mail. The email-related tools include `search_email`, `read_email`, `read_thread`, `draft_email`, `archive_email`, `delete_email` and `list_folders`.

*Request 3: "find my dentist's address in my contacts."* The last request concerns the address book. Four tools deal with contacts: `search_contacts`, `search_org_contacts`, `create_contact` and `delete_contact`.

The three examples therefore span calendar, email and contacts, and in each case Fastmail says the work is done on the user's actual account data.